An IT administrator at a logistics firm keeps emailing two hundred engineers, asking each to flip a switch so the company's Claude Code plugins stay fresh. Half of them ignore the message, and old plugin versions linger.

She can make the change once, centrally. Claude Code's background auto-update refreshes plugin marketplaces and installed plugins unattended after a session starts, and it is off by default for a company-hosted marketplace. In managed settings, the settings that administrators control, she finds the marketplace's entry under `extraKnownMarketplaces` and sets this on it:

```json
"autoUpdate": true
```

Auto-update is then on for everyone who receives those managed settings, with no action from each engineer. The marketplace owner couldn't have done this from the catalog, because `marketplace.json` has no field for it.